Next quarter, a marina management company plans a fresh connection between Claude and its berth reservations, reusing the same two clusters that hosted the old one. Leftover files from the previous setup could carry into it. That is why the last step of removing an MCP tunnel in Claude Enterprise is deleting the stored credentials: it keeps a new install from picking up the old certificate authority (CA) again.

The deletion happens on each install separately, so both clusters need it, each with its own cluster context, install name and directory. On Helm, that means deleting the install's Secrets; on Docker Compose, its `data/` directory. Backups count as well. Once no install uses that CA anymore, delete any backup copy of these credentials.